**Pattern `image_url_resigned`: does the name mean the Claude API rejects re-signed links?**

The name points at a lead, but the check itself compares bytes and ignores the URL string. A rotated URL that serves identical bytes passes.

This preserved-thinking pattern (kind `media_content_changed`) is reported when a URL-sourced image or document block changed, or when its bytes differ from what the first fetch returned. Preserved thinking needs the history before a replayed thinking block to be unchanged, and different media content violates that. The request-diff script `prefix_diff.py` prints `content[j] (image) changed`.

Investigate URL re-signing code and re-uploads. For content referenced across turns, use a `file_id` or base64 from the first request.